**First-time setup on a new laptop**

Marcus, a consultant who wants Claude to generate client spreadsheets and decks, has the claude-cookbooks folder but no environment or key configured. The Claude Cookbook notebook "Introduction to Claude Skills" (October 14, 2025) lays out a one-time Python setup:

```bash
cd /path/to/claude-cookbooks/skills
python -m venv venv
source venv/bin/activate   # macOS/Linux
# OR
venv\Scripts\activate      # Windows
pip install -r requirements.txt
cp .env.example .env
```

He edits `.env` and adds his key as `ANTHROPIC_API_KEY=sk-ant-api03-...`.

The notebook also has to run on that virtual environment. In VSCode, he clicks the kernel picker in the top-right, selects "Python Environments..." and chooses `./venv/bin/python`. In Jupyter, he opens the Kernel menu, picks Change Kernel and selects the kernel matching his venv. The anthropic SDK must be version 0.71.0 or later.